**Getting a hook's failure back to Claude**

A failing test or lint check is most useful on an unsupervised Claude Code run when Claude sees it and repairs the problem with no prompt from you. Whether that happens comes down to the exit code of the hook, the automatic check that caught the failure. To route the failure directly to Claude so that it reads it and makes the fix, have the hook finish with exit code 2:

```
exit 2
```